**Which apps feed the Compliance API's local session endpoints, and is there a catch?**

A local session is one that runs on a user's machine. The local session endpoints in Claude's Compliance API return transcripts of such sessions from these apps:

- Cowork
- Claude Code
- Claude Science
- Claude for Microsoft 365
- Claude in Chrome
- The Claude add-ins for Google Docs, Google Sheets, and Google Slides

The condition to remember is sign-in: transcripts are captured while users are signed in with their Claude Enterprise account. Calling these endpoints requires a Compliance Access Key with the relevant scope. Cowork can also appear elsewhere, since Cowork sessions started on claude.ai web or mobile are remote sessions and come from the remote session endpoints.